**Reusing Claude API samples through a Google Cloud project**

A Python sample written for the Claude API can run on Claude Models on Google Cloud (Anthropic managed) after two edits, provided it uses no feature that the service lacks. Model IDs such as `claude-opus-5-5` are shared with the Claude API and need no change. Only `import anthropic` and `anthropic.Anthropic()` are replaced, by the import and constructor of `AnthropicGoogleCloud`:

```python
from anthropic import AnthropicGoogleCloud

client = AnthropicGoogleCloud()
message = client.messages.create(
    model="claude-opus-5-5",
    max_tokens=1024,
    messages=[{"role": "user", "content": "Hello, Claude"}],
)
print(message)
```